`execute_click` is the second half of coordinate scaling in a Python application that uses the Claude API computer use tool on a screen larger than the model's image limit. The first half captures at reduced size, and both halves share one `scale` value.

```python
scaled_width = int(screen_width * scale)
scaled_height = int(screen_height * scale)
screenshot = capture_and_resize(scaled_width, scaled_height)


def execute_click(x, y):
    screen_x = x / scale
    screen_y = y / scale
    perform_click(screen_x, screen_y)
```

`capture_and_resize` and `perform_click` are the application's own functions. The division is required because Claude's coordinates are in the pixel space of the full-display screenshots it received. With `computer_toolset_20260801`, which takes no display dimensions, nothing further is needed.